# Troubleshooting: `claude plugin tag` ends with an error

`claude plugin tag` is the Claude Code shell command that creates an annotated `<name>--v<version>` git tag for a plugin release. When tagging isn't safe, it prints the reason and exits `1`. The entries below cover the common reasons and the case of a failed push.

**There is no version.** The command found no `version` in `plugin.json` or the marketplace entry. Set one, and keep the two files consistent, because the command checks before tagging that `plugin.json` and any marketplace entry listing the plugin carry the same version. `--force` isn't the fix here, since it skips only the two checks described next.

**The working tree is dirty.** Clean up the working tree and run the command again, or pass `-f` (`--force`) to skip this check.

**The tag already exists.** A tag such as `formatter--v1.0.0` is already in the repository. `--force` skips this check too, and using it also turns off the dirty-tree check.

**The push failed.** With `--push`, the command sends the new tag to the remote that `--remote <name>` names, or to `origin` by default. A failed push produces an error exit, yet the tag remains in your local repository. Push that existing tag with git once the remote problem is solved. A run without `--push` leaves this step to you from the start and prints the push command.

**The version or tag name is unclear.** Ask for a preview, which creates nothing:

```bash
claude plugin tag plugins/formatter --dry-run
```

The plan reports which file the version came from and which marketplace entry matched, if any. It also lists the plugin name, the tag name, and the `git tag` and `git push` commands.